The Etherscan connector for Claude needs neither an API key nor an account, according to its marketplace listing, which states: "No API key or account is required." The connector gives Claude read-only access to onchain data on 60+ EVM chains through the Etherscan API V2, and its listing offers it through an "Add to Claude" link.